`anthropic.Int` wraps the integer assigned to `ExpiresInSeconds` when the Claude API Go SDK (1.65.0 or later, no beta header) uploads an expiring file to the Files API. With 86400, the PDF below expires 86,400 seconds after upload, and the last line prints its ID and expiry time. The expiry cannot be changed later and does not guarantee deletion.

```go
// report comes from os.Open("report.pdf")
temporary, err := client.Files.Upload(ctx, anthropic.FileUploadParams{
    File:             anthropic.File(report, "report.pdf", "application/pdf"),
    ExpiresInSeconds: anthropic.Int(86400),
})
if err != nil {
    log.Fatal(err)
}
fmt.Println(temporary.ID, temporary.ExpiresAt)
```